**Q: How do I add a tool to an MCP server in Kotlin, and where does its logic go?**

In the Model Context Protocol (MCP) Kotlin SDK, call `addTool` on your `Server` instance. You pass a `name`, a `description` and an `inputSchema` built with `ToolSchema`. The trailing lambda is the tool execution handler: it receives the `request`, runs the tool's logic and returns a `CallToolResult`. This example, written for kotlin-sdk 0.16.0, registers a weather alerts tool, where `httpClient.getAlerts` is your own helper returning a list of strings:

```kotlin
server.addTool(
    name = "get_alerts",
    description = "Get weather alerts for a US state. Input is a two-letter US state code (e.g. CA, NY)",
    inputSchema = ToolSchema(
        properties = buildJsonObject {
            putJsonObject("state") {
                put("type", "string")
                put("description", "Two-letter US state code (e.g. CA, NY)")
            }
        },
        required = listOf("state"),
    ),
) { request ->
    val state = request.arguments?.get("state")?.jsonPrimitive?.content
        ?: return@addTool CallToolResult(
            content = listOf(TextContent("The 'state' parameter is required.")),
            isError = true,
        )

    val alerts = httpClient.getAlerts(state)
    CallToolResult(content = alerts.map { TextContent(it) })
}
```